**`completion/complete` for MCP prompt arguments**

`completion/complete` is not limited to resource templates in the Model Context Protocol (MCP). It also serves prompts, the reusable templates that users invoke explicitly. For a prompt, the method suggests values for an argument and returns them as an array. This parameter completion works in a similar way to the support that resources have, and it helps users discover which argument values are valid.